Mei is a student who wants to see how the Model Context Protocol (MCP) works before she has written any server. She expected to spend the evening finding something to connect to.

Launching the MCP Inspector's web client is enough. When the catalog, the Inspector's writable server list, does not exist yet, the web backend seeds it with three sample servers so that a first launch has something to connect to:

```json
{
  "mcpServers": {
    "filesystem-server-default": {
      "type": "stdio",
      "command": "npx",
      "args": ["-y", "@modelcontextprotocol/server-filesystem", "/tmp"]
    },
    "everything-server-default": {
      "type": "stdio",
      "command": "npx",
      "args": ["-y", "@modelcontextprotocol/server-everything"]
    },
    "example-server-default": {
      "type": "streamable-http",
      "url": "https://example-server.modelcontextprotocol.io/mcp"
    }
  }
}
```

Two samples are stdio servers started with `npx`, and the third is reached over `streamable-http`. Only the web client seeds them; the CLI and TUI create an empty catalog.